**Q&A: How much is in the NVIDIA BioNeMo Agent Toolkit**

*How many skills does the NVIDIA BioNeMo Agent Toolkit plugin have, and what field are they for?*

Forty. The NVIDIA BioNeMo Agent Toolkit, a plugin in the Claude plugin marketplace on claude.com, contains 40 NVIDIA BioNeMo skills, and all of them are described as being for biomolecular research. The plugin is therefore a collection of many skills grouped under one listing, aimed at one scientific domain. Its maker is NVIDIA BioNeMo, and the listing's own summary opens with the count and the field: "40 NVIDIA BioNeMo skills for biomolecular research".